**Recovering from a response cut off mid-stream**

A server error, a lost connection or a stall can interrupt a response partway through streaming. In some Claude Code sessions, that interruption no longer ends the run with an error, because the response is continued automatically. The sessions covered are the non-interactive ones (`-p`, SDK and cloud sessions), and the improvement shipped in Claude Code 2.1.246.